Holding the built-in Admin role in a Claude Enterprise organization isn't enough to open the organization settings page for Claude Meetings, which is in beta. A member whose role is "Custom" can reach it when a custom role assigned to their group has the permission that matches an Owner's admin permissions. That permission, also in beta, is named Owner access (Manage).